`DISABLE_FEEDBACK_COMMAND` is a Claude Code environment variable that, set to `1`, disables the `/feedback` command and Claude-drafted feedback. It also disables `/bug` and `/share`, which report through the same path. Before v2.1.212, those two commands were aliases of `/feedback`, so the command was disabled under every name. Claude Code also accepts the older variable name `DISABLE_BUG_COMMAND`.

```bash
export DISABLE_FEEDBACK_COMMAND=1
claude
```